**Q: Our Claude marketplace sync fails with "External plugin source type is not supported. Supported types: git-subdir, github, url". How do I fix it?**

On Claude Team and Enterprise plans, this error means that entries in `marketplace.json` point outside the connected repository to a source that organization sync can't fetch. Plugins with unsupported private sources can also be skipped. Move the plugin folders into the marketplace repository and give each entry a relative path:

```json
"source": "./plugins/my-plugin"
```

Then push and re-sync.

Alternatively, upload the affected plugins one at a time. In Organization settings > Plugins & skills, click "Add," then "Upload a plugin," and select "Add to an existing marketplace."